Five minutes separate one dispatcher check from the next when self-hosted Claude Managed Agents runs on Kubernetes. A pause that the dispatcher records restarts the retention days for the agent's sessions, but recording happens only while the retention setting is greater than `0`. Operators whose server is behind the latest release have one more thing to look up, namely whether the same setting can remove session files while the agent is still paused. The setting in both cases is `dispatcher.retentionDays`.